Debugging a garden-center chain's stock-ordering agent, a developer hears that copies of its API calls may exist and asks how to open them. His organization recently got access to Enterprise Frontier Safeguards (EFS, in beta) on Claude Models on Google Cloud (Anthropic managed).

Once an organization has access, workspaces configured to retain data may keep copies of API requests and responses. This holds whether the data sits in Anthropic-managed storage or in the company's own bucket. A copy existing doesn't make it readable, though. His team can read one in only two cases: it connects **Safety Case and Transcript storage**, or Anthropic flags the copy for the team's review. Connecting that storage is the route under his team's control. He should also know that reconfiguring workspace or organization settings later doesn't remove copies already kept.